# Decision Guide: Which Zoom Windows Meeting SDK Interface or Callback Fits a Breakout Room Task?

In the Zoom Windows Meeting SDK, some breakout room tasks belong to a role interface and others are handled by reacting to an event. The choices below follow the breakout rooms guide in the partner-built Zoom plugin.

**Every case depends on a registered listener.** Role interfaces and events both arrive through an implementation of `IMeetingBOControllerEvent`, named `BOControllerEventListener` in the guide. Fetch the controller, stop if it is null, and attach the listener:

```cpp
IMeetingBOController* boController = meetingService->GetMeetingBOController();
if (!boController) {
    return;
}
BOControllerEventListener* boListener = new BOControllerEventListener();
boController->SetEvent(boListener);
```

**Choose a role interface when the application must act.**

- To create a room, modify one, configure settings or preassign users, use the Creator role, `IBOCreator`.
- To enter the room that the user was assigned, or to ask the admin for help, use the Attendee role, `IBOAttendee`.
- To enter any room with no assignment, use the Assistant role, `IBOAssistant`, which the guide calls a minor role.

**Choose a status callback when the application must respond.**

- For an incoming broadcast, override `onNewBroadcastMessageReceived(const zchar_t* strMsg, unsigned int nSenderID)`.
- For the seconds left before the rooms close, override `onBOStopCountDown(unsigned int nSeconds)`.
- For the host's invitation to come back to the main session, override `onHostInviteReturnToMainSession(const zchar_t* strName, IReturnToMainSessionHandler* pHandler)`.
- For a change in breakout room status, override `onBOStatusChanged(BO_STATUS eStatus)`.

An application that only needs to show a closing warning therefore uses `onBOStopCountDown`, whereas one that builds rooms needs the `IBOCreator` interface.